A long-running agent that pulls from several workstreams has to connect each task to the information that bears on it. Claude Fable 5 tends to do better at this when the prompt explains why something is being asked and does not leave the model to guess. One wording covers the larger task, its audience and what the output makes possible: "I'm working on [the larger task] for [who it's for]. They need [what the output enables]. With that in mind: [request]." The pattern is to give the reason, not only the request.